**Q: How am I supposed to check an amendment-history summary against the actual contract?**

Each finding tells you where to look. Mode 1 of the amendment-history skill (commercial-legal plugin, Anthropic's claude-for-legal repository) is the summary of all changes. Its section reference rule requires an inline reference on every finding, so a reader can verify it against the contract documents without searching. The skill's own example reads:

```
"Termination for convenience (§12.3): Added. Customer may terminate
on 90 days written notice with no fee after the initial term."
```

When a provision spans multiple sections, or its number changed across amendments, all references are cited:

```
"Indemnification (§9.1 base; §9.1 restated in Amendment 5)"
```